When auditing who can download batch results or read session conversation history on Claude Platform on AWS, look for the IAM actions `GetBatchInference` and `GetSession`. Both are included through the `Get*` wildcard found in three managed policies: `AnthropicLimitedAccess`, `AnthropicInferenceAccess` and `AnthropicReadOnlyAccess`. Conversation history is also readable by principals that hold an explicit grant of `GetSession`, which is what `AnthropicSelfHostedEnvironmentAccess` provides.